**I updated my reporter agent through Terraform, but its deployment is still on the old version. I only gave the deployment the agent's ID. What did I miss?**

You need `version` as well. In the Anthropic Terraform provider, the `agent` argument of an `anthropic_beta_deployment` names the agent and can optionally name a version. When it has no `version`, the deployment keeps the version it has after the agent publishes a new one.

Reference the agent resource's `version` attribute to link them:

```hcl
agent = {
  agent = {
    id      = anthropic_beta_agent.reporter.id
    version = anthropic_beta_agent.reporter.version
  }
}
```

Each change to an agent publishes a new version. With this reference in place, the apply that changes the reporter also carries the deployment forward to that version.